While updating his team's internal wiki, Daniel, a technical writer at a logistics firm, collects links about adding meetings to an Android app. He notices that the vendor's documentation seems to be organized in two different ways and wonders whether he has made a mistake.

He hasn't. The Zoom plugin for Claude, in the anthropics/knowledge-work-plugins repository, has a Meeting SDK Android reference with notes on contradictions and drift in Zoom's docs. It states that the Zoom Meeting SDK Android docs contain both legacy and current path variants: `add-features` sections appear alongside `custom-ui/default-ui` sections. Daniel should therefore expect links with either style of path when he browses the docs tree, and he can note on the wiki that both variants exist.